**Q: I'm new to this and have never used Akil. Am I right that I don't need to register separately before connecting Akil — New York City to Claude?**

That's correct. Akil, which brings New York City public records into Claude, offers two ways to sign in: with Google or with an email code. If you are a new user, Akil creates your free account during that sign-in, so the account comes into being as part of the same step. You won't be asked for a credit card or a paid Akil plan to connect, although Claude may have plan or workspace requirements of its own.